The tech-debt skill in Anthropic's Engineering plugin scores every technical debt item on three factors, each from 1 to 5. Impact asks how much the item slows the team down. Risk asks what happens if it isn't fixed. Effort asks how hard the fix is, and this factor is inverted: lower effort means higher priority. The skill calls this its Prioritization Framework.